**Archive Tunnel and the hostname**

Archive Tunnel, the Claude Tunnels API endpoint at `POST /v1/tunnels/{tunnel_id}/archive`, retires the hostname of the MCP tunnel that it archives. A retired hostname is never re-allocated, and the archival itself is irreversible. The Tunnels API is in research preview, requires the `anthropic-beta: mcp-tunnels-2026-06-22` header and may change without a deprecation period.